An application that relies on the pre-built Word Skill and on a custom Skill written in-house can use both kinds on Claude Platform on AWS. The pre-built one requires no additional setup there, and the same is true of its PowerPoint, Excel and PDF counterparts. Both pre-built and custom Agent Skills are named in the parameter that the Claude API uses for them, `container.skills`.